Two conditions decide how far a trademark triage extends beyond confusion. A famous mark brings dilution into the analysis, and a comparative claim brings in false advertising. Without either one, the walk-through rests on the confusion test used by the relevant circuit. This structure is the trademark branch of infringement-triage, the skill in Anthropic's ip-legal plugin within the claude-for-legal GitHub repository, which flags factors for an attorney rather than deciding infringement.